A product team might need Claude to filter content, or it might have a broader need for general content moderation. Either need leads to the same place. Anthropic presents techniques and best practices for performing both tasks with Claude in a single in-depth production guide, the content moderation use-case guide.